**Q: My Managed Agents custom tools need approval before they run, so a human always has the final say, right?**

Only if scripts can't reach your credentials. The reference custom tool loop for Claude Managed Agents (beta, TypeScript SDK) takes the first processed `user.tool_confirmation` event for a call as the decision, regardless of who sent it. A script can therefore approve its own call by sending that event if it can use any of these:

- an API key
- a Claude API access token
- a self-hosted worker's cloud credentials

Keep all three out of the script's reach. If that isn't possible, record your user's answer before you send it, and run a call whose `evaluated_permission` is `"ask"` (approval needed) only when that record allows it.